Free wins and tradeoffs, the two kinds of Claude API cost lever, are treated differently when a project has no eval. Free wins, such as prompt caching and batch processing, lower cost without lowering output quality, so they are safe to propose regardless. Tradeoffs (budgets, effort, model choice, multi-model architectures) exchange cost for intelligence, and the `/claude-api cost-optimize` workflow marks each one "needs an eval before applying". The audit continues rather than stopping.